**Q: I've been told that the time to object to a subpoena can be cut short by its compliance date. Does the subpoena-triage skill agree?**

It does. The subpoena-triage skill in Anthropic's litigation-legal plugin warns that objection deadlines often run from the earlier of two points: the compliance date or a fixed number of days after service. An early compliance date can therefore be the one that controls. Because of this, the skill says not to default to a single number without checking the applicable rule and any local variant. It uses the deadlines identified in its Step 0 research on the forum's rule.